**Q: Error message formula in Anthropic's ux-copy skill?**

What happened + why + how to fix it. The ux-copy skill, part of the Design plugin in Anthropic's anthropics/knowledge-work-plugins repository on GitHub, structures error messages in those three parts and illustrates them with a failed payment:

"Payment declined. Your card was declined by your bank. Try a different card or contact your bank."

The first sentence, "Payment declined.", reports what happened. The second gives the reason, which is that the bank declined the card. The third tells the user how to fix the problem and offers two options: using a different card or contacting the bank.